**What kinds of work is the Ralph Loop plugin actually meant for? I'm starting a project from scratch.**

A from-scratch project fits one of the listed cases. The Ralph Loop plugin for Claude Code repeats the same prompt to Claude until a task is complete, and its help command names four kinds of work that Ralph is good for. These are well-defined tasks with clear success criteria, tasks that require iteration and refinement, iterative development with self-correction, and greenfield projects.